Code review on a crossword publisher's clue-checking service turns up this line: `.system(houseStyleGuide)`. The guide is long and identical on every call, and the reviewer asks where one would flag it for reuse. The author can find no place to do so.

There is none on that overload. Prompt caching in the Claude Java SDK needs cache control attached to the system prompt, and `.system(String)` cannot hold it. The alternative, `.systemOfTextBlockParams(...)`, takes a list of `TextBlockParam` objects, and each of those accepts `.cacheControl(...)` with a `CacheControlEphemeral`.

```java
MessageCreateParams params = MessageCreateParams.builder()
    .model("claude-opus-5-6")
    .maxTokens(16000L)
    .systemOfTextBlockParams(List.of(
        TextBlockParam.builder()
            .text(houseStyleGuide)
            .cacheControl(CacheControlEphemeral.builder().build())
            .build()))
    .addUserMessage(clueToCheck)
    .build();
```

The style guide's wording stays as it was; only the builder call changes. Both classes live in `com.anthropic.models.messages`.